**We run three different Claude models across our services. For retirement planning, can I track one date per family, like "Opus" or "Haiku"?**

Track it per model ID instead. Every Claude model ID has its own distinct deprecation and retirement schedule, so `claude-opus-4-7` and `claude-opus-4-8` need separate rows in your plan even though both are Claude Opus models.

The ID's format makes no difference. A dated ID from before the 4.6 generation, such as `claude-haiku-4-5-20251001`, has its own schedule, and so does a dateless ID such as `claude-sonnet-5`. A dateless ID from the 4.6 generation or later is a fixed snapshot and doesn't route to the latest version, so switching to a successor means changing the ID your service sends.